An agent view screen that ignored keystrokes on Windows had a specific cause in Claude Code before v2.1.248: a previous program had left the terminal tab in win32-input-mode, and the key records sent by such a tab went undecoded. Version 2.1.248 fixed keyboard input for that case in agent view, the research-preview manager for background sessions that starts with `claude agents`.